The `search` skill in Anthropic's enterprise-search plugin treats authority, one of its ranking factors, as dependent on the type of question. For factual questions, official docs outrank wikis, and wikis outrank chat messages. For "what did we discuss" queries, conversations outrank docs. The skill states the rule for Claude in these words: "Official docs > wiki > chat messages for factual questions; conversations > docs for "what did we discuss" queries".